A sales operations manager is writing onboarding notes and wants to explain, in order, what happens between typing a description of a target buyer and receiving a finished list of people.

For the Apollo plugin for Claude Code and Cowork, the `/apollo:prospect` skill lays out seven steps:

1. Parse the ideal customer profile (ICP) into structured filters.
2. Search for companies.
3. Enrich the top companies.
4. Find decision makers.
5. Enrich the top leads.
6. Present the lead table.
7. Offer next actions.

Companies come before people in this order: the search for decision makers is scoped to the domains of the companies enriched in step 3. Step 5 carries a credit warning, so the user is told the exact credit cost before leads are enriched. Her notes can follow the same numbering.